Opening a file saved on your computer, editing something you made in Claude, or using Personal Finance are requests that the Claude Duet research preview can't fulfill. Claude Duet, the version of Claude you message like a person, gets read access to your work in Claude without the ability to alter it, and not every project is visible to it. Connectors aren't all fully capable there either: some, such as Slack, come with limits when used in Claude Duet.